# Design note: where Claude Code cloud sessions get their hooks

**Problem.** A team's SessionStart hook, a command that Claude Code runs after it launches, lives in each developer's `~/.claude/settings.json`. It never runs in cloud sessions, because SessionStart hooks in that user-level file stay on the developer's machine.

**Other sources of hooks.** In an Anthropic-hosted environment, Claude Code runs hooks from the organization's server-managed settings. Some sessions don't receive those settings, and Claude Tag sessions are an example. A self-hosted environment, which runs on compute the organization operates, adds two more sources: hooks the operator seeded from the runner host's `~/.claude/`, and hooks in the runner image's managed settings file, provided that file is among the managed sources Claude Code applies.

**Decision.** Move the dependency hook into the repository's `.claude/settings.json`:

```json
{
  "hooks": {
    "SessionStart": [
      {
        "matcher": "startup|resume",
        "hooks": [
          {
            "type": "command",
            "command": "bash \"$CLAUDE_PROJECT_DIR\"/scripts/install_pkgs.sh"
          }
        ]
      }
    ]
  }
}
```

The hook fires only for `startup` and `resume`, as the `matcher` specifies, and it locates `scripts/install_pkgs.sh` from any working directory because `$CLAUDE_PROJECT_DIR` points to the repository root.

**Limits.** A cloud thread in a project doesn't run repository hooks, and an Anthropic-hosted session with several repositories doesn't load them either. In Anthropic-hosted environments, both cases need a setup script, the Bash script that runs before Claude Code launches. That script isn't kept in a settings file. It is entered in the environment dialog at claude.ai/code, or on the **Cloud environments** admin page for a shared environment.